Amateur astronomers plan observing nights with an agent that has a long system prompt, a sky-lookup tool and thinking turned on. Its developer looks for a separate place to configure the step that condenses old chat, and considers stripping the prompt and tool from that call.

The compaction request itself is the configuration. In on-demand compaction, a beta feature of the Claude API requested with `"compaction": {"type": "summarize"}` and the `compact-2026-09-04` header, the summarization call takes its model, system prompt, tools and thinking settings from the request that triggers it. The system prompt and tools should be the ones the rest of the conversation uses, so both stay in. On a model with preserved thinking, a mismatch invalidates the thinking in any turns the app keeps. Because `max_tokens` caps the entire call, thinking included, it must leave space for the summary.